Summaries fire after only a few messages in a bakery's production-scheduling bot. Its developer copied a threshold of 2000 tokens from sample code, then measured the chat by input tokens alone.

Both choices need revisiting. The Python example of keep-tail compaction on the Claude API (beta `compact-2026-09-04`, model `claude-opus-5-6`), which summarizes older turns and keeps the latest ones verbatim, sets `COMPACT_AT_TOKENS = 2000` only so that a short demonstration reaches the limit. A real application sets that value close to its actual input budget.

The size measurement should include the reply just received:

```python
conversation_tokens = response.usage.input_tokens + response.usage.output_tokens
```

Output tokens count because that reply is appended to the history and travels with the next request. The bot compares `conversation_tokens` with `COMPACT_AT_TOKENS` and compacts when the total is larger and the chat has more turns than it keeps.